**Who does what when a custom tool is called**

Three parties share the work when an agent in Claude Managed Agents (beta) calls a custom tool, a tool whose code your application executes.

*The server* produces the outcome. Under the `auto` policy it determines whether to allow the call, deny it or ask you, and the call's `evaluated_permission` reads `allow`, `deny` or `ask`.

*The SDK helper* acts on the outcome, provided it is recent enough. Tool runners and environment workers both contain this logic starting with these releases:

- Python SDK 2.16.0
- TypeScript SDK 1.16.0
- Go SDK 2.17.0

The logic they take over is what you would otherwise write by hand: run allowed calls, hold `ask` calls until they are approved, skip denied calls, and skip calls that closed before they were run. Older tool runners and environment workers can execute denied calls, so update before you put a policy on a custom tool.

*Your application* keeps the decision. Neither helper answers an `ask` for you. Each such call needs a `user.tool_confirmation` event from your code, with `result` set to `"allow"` or `"deny"`.

The parties meet in the session event stream, the channel through which an application sends events to a session, streams its responses, and interrupts or redirects it while it runs. An interrupt has a consequence for tool execution: a pending custom tool call may close as a result. A call that closed before you ran it must be skipped, whatever outcome it had been given.